**Where organization-level beta calls live in the Anthropic Rust SDK**

A Rust program that works with an organization's plugins, plugin marketplaces, academy enrollments, connectors, connector requests, connector request blocks or telemetry destinations needs the `/v1/organizations/...` endpoints. The Anthropic Rust SDK exposes them through one pattern: choose the resource, pass the method its own params struct, and await the result. Listings arrive wrapped as `Page<T>`, for example `Page<BetaTelemetryDestination>`. The shared starting point for all of these beta resources is `client.beta().organization()`.

```rust
// params: TelemetryDestinationListParams; returns Page<BetaTelemetryDestination>
client.beta().organization().telemetry_destinations().list(params).await
```